**Seeing how your MCP server answered a test call**

After a member asks Claude to use a tool through a Claude Enterprise MCP tunnel deployed on Kubernetes, you have 2 minutes to run the log search below, which uses `--since=2m`:

```bash
kubectl -n mcp-tunnel logs -l app.kubernetes.io/component=gateway \
  -c mcp-proxy --prefix --tail=-1 --since=2m | grep "request completed"
```

Match the connector's hostname against `request_host` to pick out the call, then read `status` to see what the MCP server returned. Both fields appear in the `request completed` lines of the `mcp-proxy` container.